Producing a plant's morning report overnight takes three stages in the Claude for Manufacturing plugin. The `data-consolidate` skill handles the join of the exports, the `daily-production-report` skill follows with OEE (overall equipment effectiveness) and the rankings, and a publish step comes last. Together these form what the plugin numbers Chain 3. The skill that is Chain 3, and that owns the final publish step, is `morning-plant-pulse`.